**When user-level OAuth is not enough for a Zoom integration**

An integration that reaches beyond its own user's resources needs admin-level scopes. Listing all users takes `user:read:admin` and creating a user takes `user:write:admin`. Getting any user's meetings requires `meeting:read:admin`, and creating a meeting for others requires `meeting:write:admin`. Listing any user's recordings needs `recording:read:admin`, deleting any recording needs `recording:write:admin`, and accessing any user's phone needs `phone:read:admin`. None of the seven is possible with user-level OAuth, according to the authorization-patterns reference of the partner-built Zoom plugin for Claude.